When `Shift+Up` or `Shift+Down` does nothing in Claude Code, or scrolls the window instead of changing the effort level, the terminal may not be forwarding those keys. Apple Terminal, Git Bash, and Konsole are examples where this can happen. Switch to `Ctrl+X =` for raising and `Ctrl+X -` for lowering. If that also leaves the level unchanged, review the version, model and provider requirements for the shortcuts, or run `/effort` and pick the level there.